A Model Context Protocol (MCP) client built only for the new stateless protocol versions, with no support for the legacy `initialize` handshake, can simply send requests in the version it prefers. If a server answers with `Unsupported protocol version`, the client deals with that error in the normal way. Such a client can skip the initial `server/discover` probe, according to SEP-2575, "Make MCP Stateless", which was created on 2025-06-18 and is preserved as a Final-status record of the accepted design.